**I'm a developer and I ask for Claude Code Review a lot on my pull requests. Am I burning through my own plan allowance every time I do that?**

No. Claude Code Review charges go to your organization. They aren't assigned to the person who opened the pull request or to the person who asked for the review.

They also don't draw on the usage included in the plan. Code Review is metered by token usage and paid for through usage credits, which are billed apart from the plan's included usage. Each review you request still spends money, but it's the organization's usage credits that pay for it.